`oauth_scope` on a Workload Identity Federation rule affects whether the issuer behind that rule can be updated through Anthropic's Admin API. A federation rule binds an issuer, which is a registered OIDC identity provider, to a service account. An OAuth caller cannot update an issuer that backs a rule whose `oauth_scope` is anything other than `workspace:developer` or `workspace:inference`. An issuer used by an `org:admin` rule is one such case.